**Task completion notification in Claude Code**

The task completion notification is what Claude Code delivers when a subagent task finishes. It includes two values that an Agent Skill eval needs: `total_tokens` and `duration_ms`. When each eval run is executed as a subagent task, these are the token count and duration to record in that run's `timing.json` file. Save them immediately, because they aren't persisted anywhere else.